**Keeping subagent test comments off pull requests**

Subagents, meaning secondary agents at work during a Claude session, can produce test comments that do not belong on a pull request. Stopping those from being published is the reason Claude Code Action holds back any inline comment submitted without `confirmed: true`. Held comments are examined after the session: tests and probes get filtered, and actual review feedback goes through. This buffer-and-classify behavior belongs to the `mcp__github_inline_comment__create_inline_comment` tool.